Camille edited two lists of host names in her organization's Claude Desktop setup: the places the workspace may connect out to, and some extra hosts allowed as referrers during sign-in redirects. Her change alert, which watches only for endpoint changes, stayed silent.

The alert reads `endpoint_changes` on the `claude_desktop_deployment_configuration_updated` activity from the Compliance API (`GET /v1/compliance/activities`), which logs each creation or replacement of the Claude Desktop deployment configuration. Host lists that are not URLs are not endpoint entries, so neither edit appears there.

The two lists are treated differently. A change to the workspace egress allowlist is reported under `local_execution_settings_changed`, an array of setting paths that never includes the values. Extra sign-in redirect referrer hosts are not reported at all. Camille can extend her alert to watch `local_execution_settings_changed` for the allowlist, but this activity gives her no entry for the referrer hosts.